The Claude Code Migration Kit's translation kickoff prompt describes four agents per file as "the multiplier and the product". The kit supports this with its own run history. It reports that Run 1's catches came from adversarial review at the map, inventory and bakeoff stages. It also reports that the one run that skipped the per-file review pass hit, in the compile step, the exact failure class the pass exists to catch. The prompt points to RUN-NOTES, Run 1 deviations, for the record.